**Questions and answers: the idealista integration for Claude**

*Which countries does it cover?*
idealista's listing in the Claude marketplace names Spain, Italy, Portugal and France, and labels France as beta. The listing claims that connecting idealista with Claude opens up the largest selection of property listings in those countries.

*What does a user get access to?*
The listing mentions photos, descriptions of the properties and idealista maps, paired with Claude's conversational capabilities.

*How are requests made?*
Either voice or text works. A user can also refine a search by stating specific requirements to Claude.

*What kinds of request does idealista suggest?*
Its three examples cover different cities and different types of property. One asks for flats with a lift in Madrid's Malasaña area costing under €1,000 a month. Another looks for a motorcycle garage in Lisbon. The last seeks rooms in Florence that have a private bathroom and a terrace. The examples therefore range over flats, a garage and rooms.

*Which tools does the integration provide?*
There are four: `search_properties`, `property_detail`, `guide_idealista_assistant` and `get_howto`.